**One Entra ID user appearing as several creators**

A person who reaches a self-hosted Claude Managed Agents server through more than one client application can end up recorded as multiple creators when Microsoft Entra ID issues the tokens. The cause is the `sub` claim, whose value Entra ID varies per client application. The fix is to identify the person by `oid`, configured in the provider's entry under `auth.issuers`:

```yaml
subject_claim: oid
```